Whether Claude can operate your screen from the Code tab of Claude Desktop depends on platform, plan, and the app itself. The machine has to run Windows, or macOS at version 14 or newer. Pro, Max, and Ultra subscribers have access, while Team and Enterprise plans get it as a public beta. Claude Desktop also has to be open and running. The feature these conditions govern is called computer use.